**My Claude Tag bundle restricts paths to one Cloud Storage folder, so sessions can't touch anything else through the Agent Proxy, correct?**

That isn't guaranteed. A bundle's method and path limits check only what a request shows. A Google Cloud batch or copy request sent through the self-hosted Agent Proxy can act on other objects that the proxy's identity can reach.

To refuse batch requests, list at least one block type in the `SELF_HOSTED_AGENT_PROXY_BLOCK_DANGEROUS_CLOUD_CALLS` environment variable. Any type does it. The `storage` type also covers some Cloud Storage copies, though not all of them. These blocks are best effort, so the identity's roles remain the limit: grant access per bucket or dataset.